**Signing in to Claude Code with API billing**

A developer whose Claude Code usage is billed through the API authenticates with Anthropic Console. On March 18, 2026, Claude Code 2.1.79 gave that route its own option on the login command, so that Console authentication could be requested from the command line. The option is the `--console` flag, and the full command reads:

```bash
claude auth login --console
```